**Cloud Cowork toggle: which activity type?**

There are two, both in the Claude Compliance API activity feed at `GET /v1/compliance/activities`, and they use the word "remote" where you might expect "cloud".

`org_cowork_remote_enabled` appears when running Cowork in the cloud is enabled for the organization, which allows members to run Cowork sessions in Anthropic-hosted remote environments. `org_cowork_remote_disabled` appears when it is disabled, after which members can no longer run Cowork sessions in those environments.

These are separate types from `org_cowork_enabled` and `org_cowork_disabled`, which record Cowork itself being enabled or disabled for the organization. Include the remote types explicitly in `activity_types[]` if you filter the feed and want cloud changes returned.